**After a renewal or a new CA: finishing the update on each added host**

Either event, a renewed certificate or a new certificate authority (CA), means that the added Docker Compose hosts of a Claude Enterprise MCP tunnel need updating one by one. Placing the first host's `data/tls.crt` and `data/tls.key` on the machine, setting owner `65532` and mode `0600`, and removing transfer copies doesn't complete the job. Files swapped in through `mv` or `install` go unnoticed by a proxy that is already running. The update ends when you create both containers again.